Siobhan, an IT operations manager at a game studio, sets a 90-day cleanup period for Claude and starts an announcement saying that everything the studio does with Claude now expires on that schedule. A developer replies that the studio also uses Claude Code and asks whether that is included.

It isn't, and the announcement needs narrowing. The custom data retention setting, found in an Enterprise organization's Organization settings, governs conversations, projects, and artifacts in the new unified Claude experience (Chat and Cowork unified). Among the things it doesn't cover are:

- Cowork history stored on a member's computer
- transcripts and memory kept by Claude Code, including Claude Code on the web
- transcripts and memory kept by Claude Tag and other products outside chat and Cowork

Siobhan should list these as exceptions so that nobody expects the 90 days to clear them.